**Q: From experience, latency tooling chases milliseconds and leaves quality as my problem. Are Anthropic's latency resources for the Claude API the same?**

No. Two of them build quality into the work. The Claude Cookbook notebook on latency optimization for the Claude API creates a latency eval for a sample agent, applies one technique at a time, and checks that output quality stays above a threshold. The `/claude-api latency-optimize` command, part of the Claude API skill and run in Claude Code, measures where your application waits for the Claude API and tests changes that shorten the wait without lowering output quality.

The concern is reasonable, because some speed techniques are blunt. A response that reaches the `max_tokens` limit, for example, gets cut off by the API, possibly mid-sentence or mid-word.